**Q: My old bookmarks for the Alaska, West Virginia and Nevada Medicaid manuals seem off. Did those sites move?**

All three had changed when the `STATES.md` scrape checklist in the fraud-detection skill of Anthropic's anthropics/healthcare repository was compiled. Alaska's manuals.medicaidalaska.com returned NXDOMAIN, a DNS answer that the name does not exist, and the content had moved to the DHSS extranet. The checklist lists https://extranet-sp.dhss.alaska.gov/hcs/medicaidalaska/Provider/Sites/BillingManuals.html as the index. West Virginia's old dhhr.wv.gov/bms paths were dead, and its policy manuals are at https://bms.wv.gov/providers/policy-manuals. Nevada's dhcfp.nv.gov still responds, but it sends a 301 redirect to nevadamedicaid.nv.gov. For each of the three states, the checklist records that curl returns 200 with no login.